# Annotated diff: a Python notes assistant moves to Claude Haiku 5.5

This patch updates the application's own settings and helper code in an assistant that calls the Messages API on the Claude API. It was built for Claude Haiku 3.5.

```diff
-MODEL = "claude-3-5-haiku-latest"
+MODEL = "claude-haiku-5-5"

+EDITOR_VERSION = "text_editor_20250728"
+EDITOR_NAME = "str_replace_based_edit_tool"

 def is_known_tag(value, tags):
-    return value in tags
+    return value.rstrip("\n") in tags
```

**`MODEL`.** The removed value is the alias of `claude-3-5-haiku-20241022`. The dated ID would get the same replacement, and so would Claude Haiku 3's `claude-3-haiku-20240307`.

**`EDITOR_VERSION` and `EDITOR_NAME`.** Code that uses the text editor tool moves to `text_editor_20250728`, which goes by the tool name `str_replace_based_edit_tool`. One command is absent from this version: `undo_edit`. Any handler kept for it can be deleted.

**`is_known_tag`.** The helper checks a string parameter from a call to the assistant's tagging tool. Claude 4.5 and later models, including Claude Haiku 5.5, don't remove trailing newlines from such parameters, so an exact test against `"work"` fails when the value is `"work\n"`. The fix strips newlines for the comparison only.

**What the diff assumes.** These lines belong to the second of two stages. A project on Claude Haiku 3.5 or Claude Haiku 3 begins with every change that Claude Haiku 4.5 code needs, such as removing sampling parameters and assistant prefill, and then makes the changes specific to the older models. Besides the three shown here, that second stage covers the code execution tool version, stop reasons, and prompts.